**Troubleshooting: the scheduled cost-anomaly report did not appear (Claude Cowork)**

*Symptom.* A scheduled task in Claude Cowork was meant to produce the monthly cloud cost anomaly report, but the month's folder contains no new report.

*Check 1: could Claude reach the folder?* When a scheduled task uses a folder on your computer, that computer has to be on and awake, with the Claude desktop app open. If the machine was shut down or asleep, or the app was closed, Claude had no access to the files.

*Check 2: was there a new export?* The example task fires every Monday at 7am but does its work only on a condition:

```text
Set up a scheduled task for every Monday at 7am: if a new month's billing export is in Infra/cloud-cost, run /cost-anomalies against it, write the anomaly report to that month's folder, and put the one-line summary for the infra channel at the top.
```

The analysis runs on the first Monday after the new export lands in the folder, so a Monday with no new export yields no report.

*Check 3: does the task exist?* Scheduled tasks are created either by asking Claude, as above, or by opening Scheduled in the sidebar.

*Check 4: was the skill saved?* `/cost-anomalies` is a custom skill, made after you tell Claude your own rules, such as your tag scheme and the spikes you have already accepted. The request is "Make what we've done in this task so far into a skill called /cost-anomalies." After that you review the skill, and you save it yourself if Claude hasn't already done so.